**Each time a user clicks "Run" in our Ruby app, we call `agents.create` and then `sessions.create` for Claude Managed Agents. I thought agents were throwaway objects. Aren't they?**

They aren't. An agent persists after it is created, so making one on every click is a mistake. Create it once, save the ID that `client.beta.agents.create` returns, and pass that ID to each later `client.beta.sessions.create` call. In production the create call belongs in setup, and the click handler only starts a session:

```ruby
# stored_agent_id was saved during setup
session = client.beta.sessions.create(
  agent: stored_agent_id,
  environment_id: environment.id
)
```

For the setup step itself, the recommended approach is to define agents and environments as version-controlled files and sync them with the `ant apply` CLI command.